**Q: I use Claude Code through Bedrock. Am I right that the account email check applies to me now too?**

You're right. Claude Code 2.1.334 improved the account email check so that it runs with an API key, with Bedrock, or with Google Cloud's Agent Platform. The release also widened what the check refuses: it now also refuses your git email as a client's identity. If you don't want the check to run, the way to stop it is to disable the Privacy plugin.